To send a new secret for a vault credential managed by the Anthropic Terraform provider, editing the secret alone is not enough. The secret sits in a write-only argument, which stays out of Terraform state and plan output, so Terraform has no way to detect that it changed. The matching `_wo_version` argument must change too. Terraform 1.11 or later is needed to set any write-only argument. On the `anthropic_beta_vault_credential` resource, the pairs look like `secret_value_wo` with `secret_value_wo_version`:

```terraform
secret_value_wo         = "new-secret-value"
secret_value_wo_version = 2
```